**We set the account-level retention mode to `none` on `bedrock-mantle`. A few of our projects were given their own mode earlier. Does the account setting win?**

The project's setting wins. On the Amazon Bedrock `bedrock-mantle` endpoint, a data retention mode set on a project overrides the account's mode. A project with its own value keeps that value after you change the account.

So when you set up an account to offer zero data retention (ZDR) on Claude models to end customers, change the account's mode to `none` and then change every project that has its own mode. Two cases call for your Anthropic account team. If a project serves Claude Fable, don't change its mode, because `none` can block Claude Fable. If a project was set up for Enterprise Frontier Safeguards, ask the team before changing its mode.